**I'm nervous about flipping on Inference hooks and blocking half the company on Monday. Can we ease in, or leave some teams out?**

You can phase it in. Inference hooks, which send a Claude Enterprise organization's governed requests to its AI security server for allow or deny verdicts, offer three controls:

- **Shadow mode** watches verdicts on live traffic and takes no action on them, so no one is blocked by those verdicts.
- **A rollout percentage** limits inspection to the fraction of requests you pick.
- **Exclusions** exempt certain members.

Exclusions are narrower than people often expect. A member is exempt only when both conditions hold: they are set to **Custom roles**, and they are assigned a role you chose to exclude.